Whether a freshly authorized claude.ai connector is usable right away in Claude Code depends on when the session began. Finish authorizing with the link that `claude mcp login` prints, start a new session, and the connector connects by itself. Keep working in a session that was open before you authorized, such as one you control from your phone with Remote Control, and you have to reconnect the connector. The command for that is `/mcp reconnect` followed by the connector's name, for example `/mcp reconnect claude.ai Slack`. From a phone or browser, it's accepted when that session runs in an interactive terminal.